The last pull request from Tomás's Model Context Protocol (MCP) collaboration merged five weeks ago, nothing new is in progress, and the channel has gone silent. He wonders whether he must invent work to keep it alive.

His MCP Working Group has simply reached a retirement condition. SEP-1302, created 2025-08-05 and preserved as a Final historical record, retires a Working Group in any of these cases:

- Community moderators or core+ maintainers decide it is not meeting expectations.
- It has had no work-in-progress Issue or PR for at least a month.
- It has completed all the Issues and PRs it intends to pursue.

Five idle weeks satisfies the second case, and if the merged PR was the last one planned, the third applies too. Interest Groups, the discussion-oriented kind, differ: they are retired only by a moderator or core+ maintainer decision.